The Honeybadger plugin in the Claude marketplace is Honeybadger's official MCP server, and its tool list includes a group of retrieval tools whose names begin with `get_`. Among them are `get_alarm`, `get_alarm_history`, `get_check_in`, `get_dashboard`, `get_deploy`, `get_fault`, `get_fault_comment` and `get_fault_counts`. By name, two of these concern alarms and three concern faults, while check-ins, dashboards and deploys have one each.